**Q: Vals plugin from Val Town: just the MCP server, or more?**

More. According to Val Town's listing in the Claude marketplace, the Vals plugin bundles two things: the Val Town MCP server and a collection of platform skills. The skills cover eight areas of working on Val Town:

- HTTP vals
- cron/intervals
- SQLite
- email
- OAuth
- React UI
- third-party integrations
- templates

Installing Vals therefore brings in the server and these skills together as a single package, aimed at building and deploying on Val Town. Scheduled jobs fall under the cron/intervals skill, and front-end work under the React UI skill.